**A veterinary scheduler that looks up slots between answers**

Receptionists at an animal clinic ask an assistant for openings. Claude calls a calendar function, reads the result, then calls a second function to hold the slot. The developer has just switched on thinking through the Claude API's `thinking` field and plans to leave the loop's code untouched.

This back-and-forth is a tool loop, and the Claude API has rules for thinking with tool use on four points. The developer checks the code against each one:

1. Blocks to send back: which blocks from a response return to the API with the next request.
2. Changes during a turn: what applies when something changes partway through.
3. Tool choice: how it works while thinking is on.
4. Where thinking appears within the loop.

Code written before thinking was enabled has been checked against none of the four.